**Our internal tool prints "all project content removed" whenever Compliance API Delete project succeeds. Is that message too strong?**

It overstates the result. For a claude.ai project in the new projects experience, a 200 means the project itself is gone, not everything connected to it.

These can remain:
- some of the project's remote sessions
- sessions from before an upgrade from a classic project
- some scheduled tasks, which can keep running and which their owner can delete in claude.ai
- files that users uploaded, since the project held its own copies
- some chats

These do remain:
- artifacts that the sessions published
- files that the sessions left on users' computers or on self-hosted runners

"Project deleted" would be an accurate message for your tool to print.